**I thought pinning `npx <package>@1.2.3` was all the Claude plugin directory wanted. Why is my hook flagged?**

An exact version alone doesn't satisfy the directory in a hook, in a skill's `` !`…` `` line, or in a script, and that includes a script that starts a server. Those places need a lockfile as well.

If your organization has Verified status, the scan that runs after you submit refuses a new plugin with this kind of problem, and it also refuses an update that introduces one. The finding reads **Installs code in a way the directory can’t check** and names the specific problem. Anything your live version already contains can stay as it is.